**Reading unfamiliar strings in a Claude API codebase from 2025**

Old repositories contain identifiers with no explanation beside them. This lookup covers six from Claude Platform releases in summer 2025.

| String | What it is | What to know |
|---|---|---|
| `search-results-2025-06-09` | Beta header for search result content blocks | Not required on the Claude API and Vertex AI after the feature left beta there on August 8, 2025 |
| `text_editor_20250728` | Text editor tool version | Released July 28, 2025, with fixes for some issues in previous versions |
| `max_characters` | Optional parameter of that tool version | Controls the truncation length when viewing large files |
| `request-id` | Header holding the request ID | From August 19, 2025, the ID also appeared in error response bodies |
| `claude-3-5-sonnet-20240620` | Claude Sonnet 3.5 model ID | Deprecated August 13, 2025 |
| `claude-3-5-sonnet-20241022` | Claude Sonnet 3.5 model ID | Deprecated August 13, 2025 |

The two Claude Sonnet 3.5 IDs call for a change. The deprecation notice scheduled both for retirement on October 28, 2025 and recommended Claude Sonnet 4.5, whose ID is `claude-sonnet-4-5-20250929`.

A date inside a string is not always the release date. The editor version matches its July 28 release, but the search results header contains 2025-06-09 even though that beta launched on July 3, 2025.

Two more names matter only in combination: the parameters `temperature` and `top_p`. Claude Opus 4.1, launched on August 5, 2025 as an incremental update to Claude Opus 4 with enhanced capabilities and performance improvements, accepted either one but not both. A request builder that sets the pair together and targets Claude Opus 4.1 has to drop one of them.